**How do I remove a domain rule from a Claude Tag Bundle in Python, and how do I know it worked?**

Call `delete` with the domain entry's ID and the Bundle's ID. The Claude Tag API is in beta for Claude Enterprise organizations only, and the Enterprise Admin API key needs `write:claude_tag`.

```python
import anthropic

client = anthropic.Anthropic()

deleted = client.beta.organization.claude_tag.bundles.domains.delete(
    "apr_01Tk7mWb4XcQ9dF2yLs8Vn3e",
    bundle_id="capp_011CZkZjLP1cWxj5EtMmdgbq",
)

print(deleted.bundle_domain_id)
```

Confirmation comes in the response, which carries the type `bundle_domain_deleted` and echoes the removed entry's ID:

```json
{
  "type": "bundle_domain_deleted",
  "bundle_domain_id": "apr_01Tk7mWb4XcQ9dF2yLs8Vn3e"
}
```

Note that the field is `bundle_domain_id`. Entries marked read-only can't be deleted through the API.